`BetaFallbackInfo`, `BetaFallbackInfoParam`, `BetaFallbackRefusalTrigger` and `BetaFallbackCreditUsage` are fallback-related object types in the Claude API's beta Messages reference. `BetaFallbackInfo`, which has a `model` field, and `BetaFallbackInfoParam` each identify one hop of a fallback transition. `BetaFallbackRefusalTrigger` indicates that the `from` model declined for policy reasons. `BetaFallbackCreditUsage` reports the outcome of the `fallback_credit_token` presented on the request.

```
BetaFallbackInfo object
  model: Model
```